A graduate student assembling the bibliography for a trial protocol finds that four co-authors used four different citation styles. He needs to choose one.

Section 11, References, of the clinical trial protocol template in Anthropic's anthropics/healthcare repository (clinical-trial-protocol skill) asks for a list of relevant literature and citations for all publications referenced in the protocol's text. The format should be consistent, standard and modern. It might depend on what the anticipated journal requires, with N Engl J Med and JAMA given as examples. The preferred format is that of the International Committee of Medical Journal Editors (ICMJE).

The template's sample journal citation reads: "Veronesi U, Maisonneuve P, Decensi A. Tamoxifen: an enduring star. J Natl Cancer Inst. 2007 Feb 21;99(4):258-60." Samples for whole books, book chapters, web sites and electronic mail follow it.